# How the SDKs Package Support for Claude Platform on AWS

Each Anthropic SDK delivers its client for Claude Platform on AWS in the manner of its own language ecosystem. Knowing the pattern tells you what to add to a project. In every language, an AWS region and a workspace ID must be available, as constructor arguments or through `AWS_REGION` and `ANTHROPIC_AWS_WORKSPACE_ID`.

**An option on the main package.** Python uses an extra: `pip install -U "anthropic[aws]"`, followed by `from anthropic import AnthropicAWS` and `AnthropicAWS()`. Rust uses a Cargo feature: `cargo add anthropic --features aws`, after which `anthropic::platforms::aws::Client::from_env()?` yields the client.

**A subpackage of the main module.** Go fetches the SDK with `go get github.com/anthropics/anthropic-sdk-go/v2` and imports its `aws` path under an alias:

```go
import anthropicaws "github.com/anthropics/anthropic-sdk-go/v2/aws"
```

The client then comes from `anthropicaws.NewClient(ctx, anthropicaws.ClientConfig{})`.

**A dedicated AWS package.** C# adds one with `dotnet add package Anthropic.Aws` and constructs `new AnthropicAwsClient()`. Java's artifact is `com.anthropic:anthropic-java-aws`, which sits beside `anthropic-java` and must be at the same version. Java supplies a backend to a client builder:

```java
import com.anthropic.aws.backends.AwsBackend;

AnthropicOkHttpClient.builder().backend(AwsBackend.fromEnv()).build()
```

**Two packages in one command.** PHP installs the Anthropic SDK together with an AWS library:

```bash
composer require anthropic-ai/sdk aws/aws-sdk-php
```

A PHP program can pass the settings directly, as in `new Anthropic\Aws\Client(awsRegion: '...', workspaceId: '...')`. When both environment variables are set, `new Anthropic\Aws\Client()` works with no arguments.